**Our escalation contact changed last week. I assume I have to sit through Privacy Legal's whole setup interview again to update it?**

No, the full interview isn't needed for that. The Privacy Legal plugin on the Claude marketplace includes `customize`, which offers guided customization of your privacy practice profile. Its purpose is to let you change one thing without re-running the whole cold-start interview, the first-run step (`cold-start-interview`) in which the plugin learns your privacy practice. Escalation contacts are among the items that the listing says you can adjust with `customize`. Others include your risk posture and your DPA playbook, which is what the plugin reviews Data Processing Agreements against.